**Questions from a team running Java, PHP and Ruby services on Claude's structured outputs**

*We want Claude's answers as JSON in a fixed shape. What is the feature?*
Structured outputs. The request includes a JSON schema, and Claude's response follows it. The feature is stable on the Claude API, Amazon Bedrock, Claude Platform on AWS, Claude Models on Google Cloud and Microsoft Foundry, for supported models such as `claude-opus-5-6`, `claude-sonnet-5-6` and `claude-haiku-5-5`.

*Does the SDK for each of our languages help with schemas?*
Yes. All three languages, Java, PHP and Ruby, have SDK helper options for structured outputs. More generally, Anthropic's SDKs include helpers whose job is transforming a schema.

*When would we send the schema as plain JSON instead?*
Plain JSON suits a schema that doesn't start out as a type in your language: one read from a file, taken from an OpenAPI spec, or assembled by code at runtime. It goes in `output_config.format`. In PHP that means an associative array passed to `JSONOutputFormat::with()` inside `OutputConfig::with()`; in Ruby it is a hash with `type: "json_schema"` and a `schema` key.

*Our shared order schema keeps growing. Can it be arbitrarily complex?*
No. Schemas used with structured outputs are subject to complexity limits, and those limits form part of the feature's schema rules.

*What else do those rules govern?*
Three more topics: the JSON Schema features that are supported, the order of properties, and schema compilation. The first has an immediate consequence, since a raw schema containing an unsupported feature gets a 400 error. Every object in such a schema also needs `additionalProperties` set to `false`.